Two messages sent back to back to a busy Claude Managed Agents session are queued and processed in the order they were sent, since both `running` and `idle` sessions take events. New work cannot always be started this way, though. If the agent stopped with `stop_reason: requires_action`, meaning it is waiting on the client, or with `budget_reached`, the session takes only events that resolve in-progress work, known as settle events. One relaxation applies when async tools are in use: a session waiting on the client will usually take a `user.message` too.